A front-end developer at a recruiting agency has placed a phone panel inside the company's web app and written code to react to its events. The handler never fires.

This symptom appears in the Zoom Phone troubleshooting guide of the Zoom Plugin, a partner-built Claude plugin in the anthropics/knowledge-work-plugins repository, under the heading "Smart Embed event listener gets nothing". Smart Embed runs in an iframe, and the guide lists four things to verify:

- The iframe is loaded from `https://applications.zoom.us`.
- The `onZoomPhoneIframeApiReady` sequence is respected.
- The `postMessage` origin checks are correct.
- Approved domains are configured in the Zoom Phone Smart Embed app settings.

The first three checks concern how the page loads the iframe and handles its messages. The fourth is a setting on the app, so the developer has to open the Smart Embed app settings as well as read the code.